**When Claude opens another session without asking**

In Claude Desktop v8.23656.0 or later, Claude in a local Code tab session sometimes puts another local or SSH session in split view with no confirmation. This usually happens if the target was started from the current session, like a suggested task, provided the current permission mode isn't Plan. For other targets, it usually happens when the current session runs in Auto or Bypass permissions, although some combinations still ask, for instance Auto opening a session that is in Bypass permissions. Outside those cases, the user first sees an approval card.